**Q: Can I hand the remote session list 40 email addresses and get back those people's cloud sessions?**

Not in that form. The Compliance API's `GET /v1/compliance/apps/sessions/remote` endpoint (Claude Enterprise only) filters by user ID through `user_ids[]`, and it takes 1–10 values per request. Look the IDs up with the List organization users endpoint, then split your 40 users across at least four requests.

Be aware of what the filter matches: the user who owns the session. A session owned by an agent has no owning user, so setting `user_ids[]` excludes every agent-owned session, including agent-owned Claude Tag sessions. To see those, list sessions without `user_ids[]`.